Claude Cowork handles performance marketing budget pacing for Austin Lau of Anthropic. He connects it to Google Ads and Meta Ads and creates a live artifact, basically an HTML dashboard, in the desktop app. The dashboard automatically pulls in daily spend and calculates pacing. Lau tells Claude in plain English how to filter campaigns, and because the ad platforms are integrated through connectors, he can update the dashboard at any time. He contrasts this with manually exporting each channel's spend into Google Sheets or paying for a third-party extract, transform and load tool.